Should the question come before or after a stack of meeting transcripts in a Claude prompt? When the input runs to 20k+ tokens, it comes after. Tests showed quality gains of as much as 30 percent from ending with the query, especially for complex, multidocument inputs; that figure is an upper bound. Instructions and examples also belong below the transcripts. The ordering helps on every Claude model, Claude Haiku 4.5 and Claude 4.6 and later models included, and long context prompting states it as putting long-form data at the top.